**Q: Vite project. How do I load the Zoom Video SDK and join a session?**

Import it from the npm package `@zoom/videosdk`, then create a client, initialize it and join. The quick start in the `build-zoom-video-sdk-app` skill, from the Zoom plugin in Anthropic's knowledge-work-plugins repository, gives this code for bundlers such as Vite or Webpack:

```javascript
import ZoomVideo from '@zoom/videosdk';

const client = ZoomVideo.createClient();
await client.init('en-US', 'Global', { patchJsMedia: true });
await client.join(topic, signature, userName, password);
```

The `init` call takes `'en-US'`, `'Global'` and an options object with `patchJsMedia: true`. The `join` call takes the session topic, the signature, the user name and the password. Both are awaited, in that order.